Dmitri added a handler to his Claude Code add-on, but nothing happens when the event should fire. He has been sprinkling debug text through the function, which never appears either.

His add-on is a mod, a Claude Code plugin (v2.1.287 or later) whose hooks are functions tied to events. Running `claude plugin validate ./first-mod` in the shell shows what Claude Code detects. For a working example, the output includes:

```text
  ❯ ./register.js hooks: session.start, tool.call, command.run{command=tally}, ui.render{component=Spinner}
  ❯ ./register.js calls: $.command.register, $.ui.invalidate
```

The `hooks:` line lists the events the module hooks, each with its filter in braces, so `command.run{command=tally}` is a hook limited to the `tally` command. The `calls:` line lists the methods of the mods API (`$`) that the module calls. Dmitri looks for his new event under `hooks:`. If it is missing there, Claude Code won't call that hook either.